Anyone looking for the 12 adversarial checks used against competition proofs will find them in `references/verifier_patterns.md`, while prompts that can be handed directly to a verifier are in `references/adversarial_prompts.md`. For tidying a proof, the beautification prompts and LaTeX template are in `references/presentation_prompts.md`, and configuration for each model is in `references/model_tier_defaults.md`. Together these make up the key references of math-olympiad, a competition math skill in Anthropic's claude-plugins-official repository.